**Which host to query when testing OAuth discovery**

In a cross-host Claude connector, where the MCP server and the OAuth authorization server have different hostnames, the discovery test is split. The MCP server gets the request for `/.well-known/oauth-protected-resource`, and a healthy answer is valid JSON with status `200`. The authorization server's issuer host gets the requests for `/.well-known/oauth-authorization-server` and `/.well-known/openid-configuration`. All three should come from a public network, and the tool is `curl -i`:

```bash
curl -i https://your-server.example.com/.well-known/oauth-protected-resource
```